**Native subagent orchestration**

Native orchestration means that Claude's latest models, such as Claude 4.6 and later models, manage subagents (specialized agents that take on delegated work) by themselves. They recognize when a task would benefit from delegation and act on it proactively, with no explicit instruction. The developer's part is to make well-defined subagent tools available and describe them in the tool definitions, then let Claude decide when to use them. Watch for overuse, particularly with Claude Opus 4.6.